**So with the algorithmic-art skill, Claude basically picks from a list of standard generative patterns, right?**

No. Anthropic's algorithmic-art skill tells Claude the opposite: "The algorithm flows from the philosophy, not from a menu of options." The philosophy is the written generative aesthetic that Claude creates first, and the skill marks it as critical that this document dictates what to build.

Claude is told to avoid thinking "which pattern should I use?" and to think "how to express this philosophy through code?" instead. The skill, found in the anthropics/skills repository, does offer techniques to consider for themes such as organic emergence, mathematical beauty and controlled chaos. It also asks Claude to build something that expresses the vision for the particular request.